**Self-test: lifecycle, naming and the published prompt of Claude Opus 4.8**

Try each question before reading its answer.

**1. A service calls the Claude API with `claude-opus-4-8` and Amazon Bedrock with `anthropic.claude-opus-4-8`. A teammate asks how IDs like these relate to aliases and pinned snapshots. Where is that explained?**

The document titled "Model IDs and versioning" describes how model IDs, aliases and pinned snapshots work. Its address is https://platform.claude.com/docs/en/about-claude/models/model-ids-and-versions.

**2. Is that also the page to open when the question is how long Claude Opus 4.8 stays available?**

No, because the two questions belong to two pages. "Model IDs and versioning" is about how the identifiers work. "Model deprecations" gives a model's lifecycle status and its retirement commitment. For Claude Opus 4.8, the status is Active (legacy), and retirement comes not sooner than May 28, 2027.

**3. True or false: each Claude model has to be looked up on a separate deprecations page.**

False. A single page, https://platform.claude.com/docs/en/about-claude/model-deprecations, tracks status and retirement commitments for every Claude model, with Claude Opus 4.8 as one among them.

**4. Anthropic publishes a system prompt for Claude Opus 4.8. Which products is it the prompt for?**

It is the system prompt that Claude Opus 4.8 uses on claude.ai and in the Claude apps.

**5. Which anchor leads to that prompt's text?**

The anchor is `#claude-opus-4-8`, in the system prompts release notes. The full link is https://platform.claude.com/docs/en/release-notes/system-prompts/overview#claude-opus-4-8.